**With `@zoom/meetingsdk-react-native`, I assume I can call `joinMeeting` as soon as `useZoom()` hands me an object. Right?**

No. The Provider Hook Pattern example in the partner-built Zoom plugin (GitHub repository anthropics/knowledge-work-plugins) warns: "Do not call wrapper methods before provider initialization is complete." The provider in question is `ZoomSDKProvider`, and the wrapper is the object that the `useZoom` hook returns inside a component:

```tsx
function MeetingActions() {
  const zoom = useZoom();
  // zoom.joinMeeting / zoom.startMeeting / zoom.cleanup
}
```

The example names three methods on that object: `zoom.joinMeeting`, `zoom.startMeeting` and `zoom.cleanup`. The warning applies to wrapper methods in general, so hold each of these calls until `ZoomSDKProvider` has finished initializing.